# Design Note: What a Teammate Starts With in a Claude Code Agent Team

**Scope.** This note covers agent teams, the experimental Claude Code feature that `CLAUDE_CODE_EXPERIMENTAL_AGENT_TEAMS=1` enables. The lead is the coordinating session. Teammates are the instances it spawns, displayed either in-process or split-pane (each in its own pane).

**Loaded at spawn.** A teammate gets a context window of its own and reads the project context that any regular session would: CLAUDE.md, MCP servers, and skills. It also receives the lead's spawn prompt.

**Restricted along with the lead.** When the lead is started with the `--setting-sources` flag, teammates load settings from that same limited list of sources. Versions before Claude Code v2.1.281 behaved differently for split-pane teammates, which loaded every settings source.

**Left behind.** The lead's conversation history stays with the lead. Facts settled in your discussion with the lead reach a new teammate when they are written into the spawn prompt.

**Handled separately.** An in-process teammate's requests are not part of the main conversation's cache TTL (time to live) bucket. Its prompt cache holds for five minutes unless you set `subagentPromptCacheTtl` to `1h`. The five-minute default applies on a Claude subscription too, and 1-hour cache writes are billed by the API at a higher rate.

**Consequence for prompts.** Put task-specific detail in the spawn prompt. For a security reviewer, four kinds of detail help:

| Detail | Example |
| :- | :- |
| Location | `src/auth/` |
| Focus | Token handling, session management, input validation |
| Background | JWT tokens are stored in httpOnly cookies |
| Output | Issues with severity ratings |